Timing the whole job at production's concurrency is the method for two particular latency changes to a Claude workload: altering concurrency, and altering the number of items per request. Other changes weighed on the eval run under a single setting that is chosen up front and left alone from the first stage to the last. In a measured latency search, that fixed setting is the total concurrency, and it is agreed when the decision rules are written.